**Questions about Claude Opus 5.6 on Amazon Bedrock, Google Cloud and Microsoft Foundry**

Teams that run Claude Opus 5.5 through a cloud platform meet different migration issues on each one.

*Our computer use agent runs on Amazon Bedrock with the `computer_20251124` tool. Can we just change the model?*

No. Computer use is the feature through which Claude requests actions that your agent loop carries out on a computer. Claude Opus 5.5 and Claude Sonnet 5.5 accept `computer_20251124` on Bedrock, but Claude Opus 5.6 answers it with a 400 error. Three changes are needed: declare `computer_toolset_20260801`, stop sending the beta header of the earlier tool version, and update the agent loop for the toolset.

*Does `speed: "fast"` work on Google Cloud?*

Yes. That setting requests fast mode, and Claude Opus 5.6 offers fast mode on both Claude Models on Google Cloud (Anthropic managed) and Claude Models on Google Cloud (Google managed).

*What happens if we send the same setting somewhere else?*

That depends on availability. Whenever fast mode isn't available for a Claude Opus 5.6 request, `speed: "fast"` produces an error. Confirm availability for each place you send traffic before you switch models.

*How do we choose a speed on Microsoft Foundry?*

On Foundry you choose it by picking a deployment, because the deployment sets the speed instead of the `speed` parameter. A team coming from Claude Opus 5.5 has two paths. Calls that can run at standard speed go to a `claude-opus-5-6` deployment. Calls that still need fast mode stay on the existing `claude-opus-5-5-fast` deployment, which means they continue to run on Claude Opus 5.5.